**Troubleshooting: a Claude API agent re-reads files or forgets figures**

This entry applies to agents using `context_management` edits: tool-result clearing (`clear_tool_uses_20250919`), which drops old tool outputs, and compaction (`compact_20260112`), which swaps earlier turns for a summary. A Claude Cookbook example of March 20, 2026 ran them with the betas `context-management-2025-06-27` and `compact-2026-01-12`.

**Find out which edit fired.** Plot context size by turn. Clearing appears as a step-down on the turn where old results were removed, and in longer sessions it can recur as context climbs back over the trigger. A compaction drop is bigger, since a whole run of turns is replaced and not merely the tool results inside them.

**Symptom: the agent fetches a document it already read.** Some of this is clearing working as designed. It loses nothing as long as the tool is re-callable, and calling the tool again is how the agent recovers a result. If the repeat reads follow closely on each clearing, adjust `keep` and `trigger`. If the task is comparing passages from several documents side by side, remove the clearing edit. That agent needs the full results in view together, cannot re-fetch them quickly enough, and will keep making redundant reads.

**Symptom: exact figures vanish after a large drop.** Compaction is lossy, and the summarizer prompt determines what is retained. Check whether the default prompt suits your task, and write a custom one if the details you need are being summarized away.

**Symptom: the edits and the memory tool do not divide the work well.** Getting clearing, compaction and memory (persistent notes across sessions) to split the job takes tuning. Run the agent under several configurations on your real workload and compare the results.